A co-browsing page that ran over HTTP during local development needs HTTPS once it moves elsewhere, since HTTP works only on loopback or local development hosts. The site also has to permit cross-origin requests to `*.zoom.us` and send Content Security Policy (CSP) headers that allow Zoom domains. Together these make up the network prerequisites that the zoom-cobrowse-sdk skill, from the partner-built Zoom plugin, lists for the Zoom Cobrowse SDK.